**Upgrade checklist: leaving `web_search_20250305` for a newer web search version**

An application on the Claude API can stay on `web_search_20250305`, which is still offered but lacks dynamic filtering. These steps cover a move to a version that has it.

1. **Know what the upgrade brings.** With dynamic filtering, Claude writes and executes code that sifts search results before they reach the context window. The benefits are better accuracy and token efficiency.

2. **Confirm the model.** The feature applies to Claude 4.6 and later models, including Fable and Mythos.

3. **Change the tool type.** Support begins with `web_search_20260209` and `web_fetch_20260209` and continues in later versions, for example:

   ```json
   { "type": "web_search_20260318", "name": "web_search" }
   ```

4. **Add nothing else for filtering.** It is built into these versions and turns on automatically. A beta header is unnecessary, and so is declaring the `code_execution` tool for this purpose.

5. **Audit any existing code execution entry.** If the application runs its own data analysis, file processing or visualization through the code execution tool, that entry must be `code_execution_20260120` or later. An older version placed beside web tools dated `_20260209` or later is rejected by the API.

6. **Extend the response handler.** From `web_search_20260209` onward, the search tool lists code execution in its `allowed_callers` by default. Responses can therefore include a `code_execution_tool_result` block holding execution output. If that block contains an `encrypted_code_execution_result`, expect `encrypted_stdout` where `stdout` would otherwise be.